**I typed my gateway's URL into Claude Tag's Connect a gateway dialog, but Run check and connect is greyed out. Is something broken?**

Nothing is broken. That button stays disabled until you tick the checkbox labeled **This gateway checks that each token's subject belongs to your organization**.

Don't tick it just to move on. The subject is the token's `sub` claim, which names one agent in one organization, and tokens for every organization come from the same issuer. Select the box only if your gateway really does reject every subject outside your organization. Any of three methods qualifies: an explicit list of accepted subjects, a match on your **Subject prefix**, or a check of the `tenant` claim, which carries your organization ID.